**`curl` through the Bash tool for local servers in Claude Code**

Running `curl` through the Bash tool is how Claude reaches local and intranet servers whose hostnames contain no dot, which WebFetch refuses. For a server at `http://localhost:3000`, the command Claude runs in Bash could be:

```bash
curl http://localhost:3000
```

You usually don't need to intervene after WebFetch turns such a URL down, because its message already points Claude at `curl`.